Translated dialogue files for a small puzzle game sometimes ship with a missing closing brace, and the studio only learns about it when a level fails to load. The developer already owns a checker for these files but runs it by hand after Claude has finished.

Agent Skills on Claude Platform suit this job. A Skill is a set of instructions, kept in a `SKILL.md` file, that Claude reads when a task makes it relevant. The common feedback-loop pattern for Skills is run validator → fix errors → repeat, and it moves the check inside the work itself:

```markdown
1. Edit the dialogue file
2. Run the checker
3. If it reports errors, fix them and run it again
4. Only proceed when validation passes
```

Step 4 is the gate that holds Claude back until the result is clean. The loop catches errors early and greatly improves output quality.